The GitHub prompting tutorial from Anthropic comes with a caveat about model versions: it was written for Claude 3 models. Its subject is prompt engineering fundamentals, taught through many examples in the repository `anthropics/prompt-eng-interactive-tutorial`. Wherever a lesson in it differs from the "Prompting best practices" page, which is Anthropic's living reference for prompting Claude, the reader should follow "Prompting best practices."